In a video studio's internal tool, two rendering jobs run side by side, and their status bars keep jumping to each other's numbers. The engineer who wrote this Model Context Protocol (MCP) client hard-coded the same label, `"job"`, into every request that asks the server for updates.

That label is the progress token, the `progressToken` value that a client places in a request's `params._meta` and that the server echoes in its progress notifications. The MCP specification, version 2026-07-28, sets two rules for it. A token MUST be a string or an integer, so an object or an array is not valid. It MUST also be unique across all active requests, which is the rule the shared `"job"` label breaks. How the value is chosen is up to the client, so giving the two running jobs `"render-1"` and `"render-2"`, or the integers `1` and `2`, satisfies both rules.